Consider a team that wants a notification center with bulk actions and filtering. The engineer's final step is asking Claude in Claude Code to implement the design. Before that, teammates ran the prototype and left comments in an asynchronous review the PM set up by sharing it. Earlier still, a designer polished the artboards that Claude first generated from the organization's design system, working from the PM's description in a conversation. This sequence is a typical Claude Design workflow.